**Turning a cited answer into footnotes**

*I expected one answer string with a list of sources at the end, which is how our old pipeline worked. What does the Claude Messages API return when it cites my search results?*

The assistant's `content` is a series of text blocks, and citations sit on individual blocks. A block that draws on one of your `search_result` blocks carries a `citations` array of `search_result_location` objects. Connecting text, such as a heading or lead-in, arrives in a block with no `citations` field.

```json
[
  {"type": "text", "text": "\n\n**Available plans:** "},
  {
    "type": "text",
    "text": "Acme Dashboard is available on the Starter plan at $10 per user per month and the Enterprise plan with custom pricing.",
    "citations": [{
      "type": "search_result_location",
      "cited_text": "Acme Dashboard is available on the Starter plan at $10 per user per month and the Enterprise plan with custom pricing.",
      "source": "https://docs.company.com/pricing",
      "title": "Pricing Plans",
      "search_result_index": 1,
      "start_block_index": 0,
      "end_block_index": 1
    }]
  }
]
```

Render the blocks in order and add a footnote wherever `citations` is present. In Managed Agents, `agent.message` events don't include citations.